Not everything Claude does in Microsoft 365 is marked as coming from an agent. On a personal account, calendar invitations and drafts Claude didn't create go untagged, whereas mail it drafts, forwards, or sends is tagged. On a work or school account, the mail Claude sends is tagged, and its calendar writes, file writes, and Teams messages are not. The tag is a message header identifying the email as agent-initiated, used by Claude's Microsoft 365 connector.